**`GET /v1/organizations/spend_limits/{spend_limit_id}` in the Claude Enterprise Admin API**

This endpoint returns one SpendLimit object, meaning a limit configured at a single scope level, looked up by its `spl_`-prefixed ID. Use it to inspect the row that a SpendSummary's `spend_limit_id` or a POST response pointed to. The Admin API key needs the `read:spend_limits` scope, and an ID that isn't found in the organization returns 404. The Claude Enterprise Admin API is in public beta for Enterprise organizations with usage credits enabled.

```bash
curl "https://api.anthropic.com/v1/organizations/spend_limits/spl_01AbCdEfGhIjKlMnOpQrSt" \
-H "x-api-key: $ANTHROPIC_ADMIN_KEY"
```